**My Python code wraps every Claude call in try/except and bumps a failure counter. That captures declined requests as well, doesn't it?**

No. When a safety classifier declines a request, the Claude API returns a refusal with HTTP status 200, so error handlers and automatic retries don't catch it and your error rate leaves it out. Give refusals a separate count by checking `stop_reason` on successful responses:

```python
client = anthropic.Anthropic()
refusal_count = 0

response = client.messages.create(
    model="claude-opus-5-6",
    max_tokens=1024,
    messages=[
        {"role": "user", "content": "How do I prevent buffer overflows in C?"}
    ],
)

if response.stop_reason == "refusal":
    refusal_count += 1
```

Make this check before reading the content. A refusal can come before any output or partway through it, and any partial output should be discarded.